A person on Claude's Free plan may want more usage in each session, priority access when traffic is high, or the chance to try new features early. All three are among the key benefits of the Claude Pro plan, the paid Claude chat plan for individual consumers, which is available in certain supported locations.